# From product requirements to schema keywords: a film review extractor

A product manager lists rules for data that claude-haiku-5-5 will pull from film reviews using structured outputs, the Claude API feature that holds JSON to a schema. The verdicts below apply the general rules, and some rules and limits differ on Claude 5.5 and earlier models, so confirm them for this model.

| Requirement | Schema treatment |
|---|---|
| Stars from 1 to 5 | `minimum` and `maximum` return a 400 error, as does `multipleOf`. Use `enum` with five numbers. |
| Source is always "press" | Use `const`. Like `enum`, it takes only strings, numbers, booleans or nulls. Complex types in an enum give a 400 error. |
| At least one genre | `minItems` of 1 works, and 0 is the only other allowed value. |
| At most three genres | Other array constraints return a 400 error, so check in code. |
| Headline under 80 characters | `maxLength`, like `minLength`, is accepted but unenforced. Check in code. |
| Spoiler flag off by default | `default` is allowed on object, array, string, integer, number, boolean and null. |
| Catalog ID like `FM-2041` | Use a simple `pattern`. |
| ID must not start with zeros, via `(?!...)` | Lookahead and lookbehind are unsupported. |

```json
{
  "stars": { "type": "integer", "enum": [1, 2, 3, 4, 5] },
  "spoiler": { "type": "boolean", "default": false },
  "catalog_id": { "type": "string", "pattern": "^FM-[1-9]\\d{2,4}$" }
}
```

In these property definitions, the class `[1-9]` replaces the lookahead. Patterns may use groups, `[]`, `.`, `\d`, `\w`, `\s`, `*`, `+`, `?` and simple `{n,m}`, anchored or partial. They may not use backreferences, `\b`, `\B` or complex large-range `{n,m}`, and complexity risks a 400 error.